**Troubleshooting: missing reports and unfamiliar labels with async tools**

These entries cover applications on the Claude Messages API that use async tools, where a slow call is answered with `status: "running"` and Claude can call the `wait` tool until the result is sent.

**Symptom: a job finished, but the user saw no report.**
Look at the response that contains the `wait` call. An empty `thinking` block ahead of it is a clue. On some models, words written before any tool call can be delivered as thinking, and the default `thinking.display` leaves the block blank.

*Fix:* offer Claude a tool that sends the user a message, and list it in `tools` from the first request onward, like the wait tool. In the system prompt, direct Claude to deliver such reports through it and to use ordinary text when nothing is running.

**Symptom: the messaging tool is in place, yet a report occasionally goes missing.**
This can still happen. The tool and the recommended text for answering wait calls improve the chances, but Claude can write text and then call `wait` anyway. On Claude Fable 5, the recommended text has a smaller effect than on the other models.

**Symptom: Claude mentions a short label that matches none of your call IDs.**
It may be the reference that the API attaches to each async call in the text it adds to results. The reference exists for Claude's use and is separate from the call's `id`. Your code shouldn't send or parse it. It can surface in responses or thinking, so users who can read those can see it, and a result that carries it isn't thereby proven to be real.